It is late on Friday, and Owen, a tutor, has written a reminder for a student's parent that should arrive on Monday instead of tonight. He also suspects an older reminder is still queued for the same parent and should be dropped.

Both tasks belong to `schedule-message`, a skill in the Conversations & SMS for GoHighLevel plugin from MakeBox. It schedules one GoHighLevel SMS or email for a later date and time, shows which scheduled messages wait for a person, and cancels them, acting after approval. Its description says to use it when someone says things like "send this tomorrow" or "on Monday." Owen can ask Claude what is scheduled for the parent, approve cancelling the old reminder, and approve the new one for Monday.